A `Glob` pattern that begins with `/` or `~`, includes a `..` segment, or contains a `{` brace may escape its search root, so the Claude Cookbook's scheduled repository reviewer refuses it. The reviewer likewise refuses any `Read`, `Grep` or `Glob` call whose `file_path` or `path` ends up outside the repository after symlinks are followed. Both checks live in one Python Claude Agent SDK PreToolUse hook, `deny_reads_outside_repo`, whose `denial` helper returns the deny decision.

```python
if input_data.get("tool_name") == "Glob":
    pattern = tool_input.get("pattern")
    if isinstance(pattern, str) and (
        pattern.startswith(("/", "~")) or "{" in pattern or ".." in pattern.split("/")
    ):
        return denial(f"glob pattern may leave the repository under review: {pattern}")
```